**Q: I mostly work in VS Code and only open a terminal when I have to. I assumed the Claude Security plugin was a terminal-only thing for a small group of testers. Is that right?**

No on both counts. As announced on Jul 22, 2026, the Claude Security plugin, which scans code for vulnerabilities from within Claude Code, is in beta for all Claude Code users. Three places support it: the terminal, the VS Code extension and the desktop app. Since you work in VS Code, you can use it through the Claude Code extension there. The label to keep in mind is "beta," which describes the plugin's release stage, while access itself extends to everyone who uses Claude Code.